# Decision guide: what to delete after migrating to a Claude Code plugin

Copying a project's `.claude/` setup into a Claude Code plugin, called `my-plugin` here, leaves two sets of files, and Claude Code loads both.

- **Skills and agents** exist under two names, because the plugin's copies carry the `my-plugin:` prefix. `/deploy` works and so does `/my-plugin:deploy`. Claude sees `reviewer` and `my-plugin:reviewer` as two subagents.
- **Hooks** take no prefix. One that appears in your settings file and in the plugin's `hooks/hooks.json` runs twice each time its event fires.

Three questions decide how to remove the duplicates.

**Do you also work where a repository plugin doesn't load?** One such place is a `claude -p` run in a CI checkout that was never trusted. If so, skip the cleanup entirely and leave the originals where they are.

**Does the plugin load without `--plugin-dir`?** That flag loads a plugin for a single session. If it is still the only way the plugin loads, wait before deleting anything.

**Does an agent file set a field that plugin agents ignore?** Those fields are `permissionMode`, `hooks`, `mcpServers`, and `initialPrompt`.

Once the first two questions allow a cleanup, sort the originals like this:

| Original | Action |
|---|---|
| Agent file in `.claude/agents/` that sets any of the four fields | Keep |
| Other agent files you copied into the plugin | Delete |
| Skill and command files you copied into the plugin | Delete |
| The `hooks` object in your settings file | Delete |